A clinical fellow drafting his first protocol hits a problem: the step that should work out how many patients to enroll returns an error, and he worries the whole draft is stuck.

In the clinical-trial-protocol skill of Anthropic's anthropics/healthcare repository, a failed sample size calculation in Step 4 does not halt the work. The skill tells Claude to show a warning with the error message and fall back to a pattern-based approach, taking the enrollment target from similar trials found in Phase 1, the research stage:

```
Warning: Sample size calculation could not be performed.
Error: [error message]

Falling back to pattern-based approach using similar trials from Phase 1.
⚠️  IMPORTANT: Sample size requires biostatistician review and validation.
```

Protocol generation then proceeds. The fellow's enrollment figure comes from comparable trials, and the warning states it still requires biostatistician review and validation.